# Troubleshooting: the eval runner scaffold exits with code 2

**Symptom.** A freshly copied `runner-scaffold.mjs`, the eval runner template in the claude-api skill for Claude apps, exits 2 on its first run.

**Cause.** This is the harness-integrity gate working as designed. The gate checks the eval harness against an approved sha, and no approval has been recorded yet.

**Fix.** The user runs the scaffold one time with `--approve-harness`. If a coding agent is building the eval, it asks the human to do this and does not pass the flag itself.

**What does approval record?** A sha covering three things:

- the runner file
- any lockfile next to the runner or in the directory from which it is run
- `_state.json.harness_paths`

**A file changed and the gate did not react.** The sha detects changes only in the files it digests. Contents of `node_modules/` fall outside it, and so does anything missing from `harness_paths`. For the same reason the sha should not be treated as the security boundary. Once the hillclimb loop, which iterates on variants of the app, allowlists the runner command for unattended rounds, the allowlist entry holds that role.

**The runner is written in Python and has no gate.** A runner ported to another language is expected to have one. It hashes the runner file together with `_state.json.harness_paths` and declines to run on a mismatch until the user re-approves, and that approval again belongs to the user alone. While adding the gate, confirm that the port also has `--variant`, `--model` and `--reps`, rep-aware filenames with resume, backoff, a per-case wall-clock ceiling and a failure sidecar.